**Four files in `iam/`**

The `iam/` directory of the self-hosted Claude Managed Agents archive supplies an access definition for each supported secret manager:

- `aws-secrets-manager-policy.json` for AWS Secrets Manager
- `gcp-secret-manager-role.yaml` for Google Cloud Secret Manager
- `azure-key-vault-role.json` for Azure Key Vault
- `hashicorp-vault-policy.hcl` for HashiCorp Vault

Use the matching file to give the server one identity that is confined to its prefix, the name prefix reserved for the server's secrets. Azure differs, because an Azure role covers a whole key vault, so that deployment needs a dedicated key vault.